**`cache_control` on a PDF `document` block**

Adding `"cache_control": {"type": "ephemeral"}` to a `document` content block caches the PDF with prompt caching, which improves performance on repeated queries in the Claude Messages API. The field sits beside `type` and `source` at the block's top level, not within `source`. A `text` block with the question follows. In this Python content list, `pdf_data` holds the base64-encoded file:

```python
content = [
    {
        "type": "document",
        "source": {"type": "base64", "media_type": "application/pdf", "data": pdf_data},
        "cache_control": {"type": "ephemeral"},
    },
    {"type": "text", "text": "Which model has the highest human preference win rates across each use-case?"},
]
```